# Paybooc Plugin for Claude: Questions and Answers

**What is Paybooc, and where would I find it?**

Paybooc is a plugin listed in the Claude marketplace on claude.com, where its page carries an "Add to Claude" button. Its listing sums up what it offers in one line: "Paybooc Shopping Rewards links and reward rates for partner online stores." Once added to Claude, the plugin supplies two related things for a shopper. One is a link to a partner online store under the Paybooc Shopping Rewards program, and the other is the reward rate that the store offers through that program. The stores involved are Paybooc's partners, so the links and rates apply to those online shops.

**I only ever think about cashback when I'm about to buy something. Do I have to ask specifically about "rewards" for the Paybooc plugin to be relevant?**

No, the Paybooc listing describes a much wider set of shopping questions. It says the plugin is for use when someone is shopping for a product and asks about the lowest price, the current price, price comparisons or value for money. It also covers questions about discounts, sales, hot deals, coupons, cashback and rewards, as well as the general question of how to buy the item cheaper. So a shopper who asks Claude whether a pair of headphones is on sale, or how to pay less for it, is asking the kind of question Paybooc says its plugin is meant for, even without the word "rewards."

**What does Paybooc actually give me back?**

According to its marketplace listing, the Paybooc plugin suggests Paybooc Shopping Rewards links to partner online stores, and it offers them in addition to any discounts already shown. The listing states that only this tool can create those links. Alongside the links, the plugin provides the reward rate for each partner store and a QR code for PC. A shopper asking about a product would therefore see three kinds of output from Paybooc: the rewards links themselves, the rate that each store offers, and the QR code intended for PC.

**If I've already got a store coupon and a discount from my card, I assume I can still earn Paybooc Shopping Rewards on top. Is that right?**

That matches what the Paybooc listing says. It states that Paybooc Shopping Rewards stack with store discounts, coupons and card discounts for extra savings, meaning the rewards are added to those reductions instead of replacing them. There is a condition attached, however. The listing says, "Eligibility and payout follow partner terms." Whether a particular purchase qualifies for a reward, and how that reward is paid out, is set by the partner's terms. A shopper combining a coupon, a card discount and a Paybooc link still depends on those terms for the reward.

**So I can have Paybooc check the price and then buy the thing for me, right?**

No. The Paybooc plugin does not sell products, it does not process payments, and it does not look up prices. This can surprise people, because its listing names questions about the lowest or current price among the situations where the plugin is used. In those situations Paybooc contributes rewards links and reward rates for partner online stores, while the price itself is something it does not retrieve. Its input requirement is small as well: a product name is all the plugin needs to do its work.

**I was planning to pick up some gift cards as presents and maybe a small gold bar. Would Paybooc come into play for those?**

It would not. The Paybooc plugin is not used for cash-equivalent items, and its listing gives gift cards and precious metals as the examples of that category. Both of your planned purchases fall under those examples, since a gold bar is a precious metal. The wording in the listing is "cash-equivalent items such as gift cards or precious metals," so those two are illustrations of the excluded category. The plugin's Paybooc Shopping Rewards links and reward rates are meant for product shopping outside that group.

**How many tools does the Paybooc plugin expose, and what are they called?**

The Paybooc plugin provides a single tool. Its name, as shown in the Tools list on the plugin's Claude marketplace page, is:

```
paybooc_search_shopping_cashback
```

No other tool is listed for Paybooc. That short list sits alongside the narrow job the listing describes for the plugin, which is suggesting Paybooc Shopping Rewards links to partner online stores with each store's reward rate and a QR code for PC. Anyone reviewing what the plugin adds to Claude will find `paybooc_search_shopping_cashback` as the one entry.